**Q: I'm an organization owner on Claude Enterprise. Shouldn't I be able to give my Enterprise Admin API key whatever permissions I want?**

No. The scopes on an Enterprise Admin API key are the permissions that decide what the key may do, and your role limits which ones you can pick. Only the primary owner is free to select any scope.

As an organization owner, you are restricted in two ways. You can choose Compliance API scopes only, such as `read:compliance_activities`, and you can choose them only on a key for your own organization. If you need something outside that, for example `read:members` or `read:analytics`, ask the primary owner.